**Describing a remote MCP server before connecting**

A client sometimes needs to know how to reach a remote Model Context Protocol (MCP) server before it has exchanged a single protocol message with it. A static JSON document with the media type `application/mcp-server-card+json` supplies that description. It does not override the running server: if the document says one thing and the live connection says another, the live connection's value is the one that counts. SEP-2127 defines this document as the Server Card, identified as `io.modelcontextprotocol/server-card`.